**Q: `ant beta:agents list | grep Research` returns one lonely field instead of the agent. How do I get the full record?**

When piped, a list command in the `ant` CLI for the Claude API defaults to indented JSON, which spreads each item over many lines, and `grep` matches line by line. Switch to `--format jsonl`, the format to use when parsing list output in a script. It prints every item as a single line of JSON, so `grep` and `head` hand back whole items:

```bash
ant beta:agents list --format jsonl | grep Research
ant beta:agents list --format jsonl | head -n 5
```

You don't need to fetch pages yourself, because list endpoints auto-paginate. The exception is `--format raw`, which prints the response body's raw JSON bytes without auto-paginating. Agents are a beta resource, hence the `beta:` prefix.